An old chat about lesson outlines still opens but refuses new messages, a course author at an online coding school reports. The chat belonged to a classic project that was upgraded to the new projects experience in Claude Enterprise, and the new project was then removed through the Compliance API.

Chats of a classic project can continue in sessions in the cloud. Upgrading moves most of the owner's sessions in it to the new project, and Delete project can delete some of those sessions. A chat whose session is deleted stays, and Get chat messages still returns its messages. It can stop taking new messages, and it can lose content that only its session held.

The developer can fetch the outlines with Get chat messages. Removing the chat takes a separate Delete chat call, `DELETE /v1/compliance/apps/chats/{claude_chat_id}`, which is permanent and needs `delete:compliance_user_data`.